# Briefing: Cross-Sample Findings in the Zoom Video SDK Windows Review

**Subject.** The Zoom plugin in anthropics/knowledge-work-plugins contains a UI Integration Guide for the Zoom Video SDK on Windows. Its production quality review examined the Windows sample apps and reported on three matters that span several samples. One needed a fix, and two were already handled correctly.

**Needs a fix: audio connection timing.** The review found this issue in the Win32 sample and in the C++/CLI Wrapper, the bridge that the C# samples share. Both set `sessionContext.audioOption.connect = true` when joining a session. According to the guide, that setting may cause audio to connect before the session is fully established, so early audio callbacks could be missed. The fix, which the review says follows the Zoom docs, is to turn the option off and start audio later:

```cpp
sessionContext.audioOption.connect = false;
// Then call startAudio() in onSessionJoin callback
```

With this change, `startAudio()` is called from the `onSessionJoin` callback.

**Correct: video subscription timing.** The guide says an app should subscribe to video only after it receives the `onUserJoin` or `onUserVideoStatusChanged` callback. The review found that every Windows sample waited for one of these callbacks before subscribing.

**Correct: resource cleanup.** All of the samples were found to implement cleanup in their form or window closing handlers. The guide's production checklist also fixes the order for shutdown: call `LeaveSession` first and `Cleanup` afterwards when the app closes.